**Library versions in the recorded run of "Retrieval augmented generation"**

"Retrieval augmented generation," a Claude Cookbook guide published July 2, 2024, includes the output of its recorded setup run. That run took place in a Python 3.11 environment. For data manipulation and visualization it had pandas 2.0.3, numpy 1.24.4, matplotlib 3.7.2, seaborn 0.12.2 and scikit-learn 1.5.1 installed. These numbers describe what was present in that environment at the time; the guide's `%pip install` commands name the packages without pinning any version.